While testing a tutoring bot for a coding bootcamp, an engineer asks "What are best practices for REST API design?" and sees an answer come back with no page retrieved. She had added the web fetch tool to the Messages API request and wonders whether it is misconfigured.

Nothing is broken. Web fetch is the Claude Platform tool that retrieves content from specified webpages and PDF documents, and Claude uses it when a request points at a specific page. General-knowledge and open-ended questions that reference no particular page get a direct answer, and her REST API question is exactly that kind.

To check that the tool works, she should send a prompt that does point somewhere, for instance "Please analyze the content at https://example.com/article". When a lesson needs to rest on one particular guide, the guide's URL belongs in the user message.